**Questions on advisor call frequency and spending**

These answers concern the advisor tool (`advisor_20260301`) on the Claude Messages API, a beta feature under the header `advisor-tool-2026-03-01`. The executor is the model doing the task, and the advisor is the stronger model it consults.

*After I lowered effort, the advisor was called less. Is that expected?*
It can happen, since reduced effort may make the executor reach for the advisor less often. Test several effort levels on the models and workload you actually use, and include runs without the advisor for comparison.

*Should `caching` always be on for the advisor tool?*
No. Reserve it for conversations where you anticipate at least three advisor calls.

*How do I stop advisor calls once a conversation has spent its allowance?*
Track the number of calls in your own code. At the limit, omit the advisor tool from `tools`. Past `advisor_tool_result` blocks do not have to be stripped from your messages.

*I removed the tool and got a 400 error. Why?*
That error can occur when your request still includes thinking blocks from earlier turns. Set `prefix_mismatch_behavior` to `"drop_block"` to avoid it.

*How can I tell how many tokens each consult produced?*
Every advisor call has a corresponding `advisor_message` entry in `usage.iterations`. Its `output_tokens` value, compared with the `max_tokens` on your advisor tool definition, tells you how much room the call had left.